**Controlling `--mcp-config` across a Claude Code fleet**

Administrators can have the `--mcp-config` flag refused, with two exceptions: a config made up entirely of in-process `type: "sdk"` servers, and a server named in `allowedMcpConfigFlagServers`. In the second case the session goes without `--plugin-dir` plugins. Other ways of adding MCP servers stay open, namely `.mcp.json`, `claude mcp add`, and a local Agent SDK application's `setMcpServers()` method, which is why `allowedMcpServers` should accompany the control. The managed setting that refuses the flag is `disableSideloadFlags`.